**A gateway that rejects an unfamiliar value**

An API gateway owner at a media company finds that messages from Claude Desktop began to fail with newer models. The gateway's logs show that it refuses a value it hasn't seen before: `per-turn-control-2026-07-01`.

For third-party (3P) deployments, Claude Desktop v19.28495.1 (2026-12-15) changed Claude Code to send that new beta value with newer models. If messages fail because a gateway refuses it, the remedy is to set `toolSearchEnabled` to `false`. Since this release, that setting leaves out the value.

The setting has a cost: it also turns off tool search, as its name suggests. The owner confirms in the logs that the refused beta value is causing the failures, and then has `toolSearchEnabled` set to `false`.